**The scan finished and the version is still blocked**

A finished content scan can leave you with either a named concern or an unclear outcome. A named concern gives you a choice: edit the plugin's files and store another version, or allow the failed scan in claude.ai. The Plugins API shows this as `completed` with `fail`, and `reason` holds the main concern. The other outcome is `completed` with `unknown`, answered by storing another version. A second `unknown`, with no edits left to make, is a case for support.